**Q: Who in a Claude Enterprise organization issues the API credential for admin automation, and do I need different kinds for invites, groups and analytics?**

The primary owner creates it in claude.ai, and one kind covers everything: a scoped key, not an `sk-ant-admin` key. With the matching scopes it calls members and invites, usage and cost analytics (beta, using `read:analytics`), and the Enterprise-only endpoints: groups and group members (read and write), custom-role reads (`read:members`), spend limits, and the Claude Enterprise Analytics API. Current SDK releases expose these under `client.beta.organization`, through accessors such as `.rbac_groups`, `.rbac_roles`, `.spend_limits` and `.analytics`. Tell the owner which endpoints your job calls so the key gets the right scopes.